Collectors photograph old coins in an app that sends each picture to the Claude API for a description. The developer knows the platform converts images along the way and searches the request options for a field that says where the conversion happens.

That location is decided at the workspace level. On Claude Platform, image transcoding counts as endpoint processing, as does code execution. Where endpoint processing occurs is controlled by workspace geo, the data residency setting that also controls where data is stored at rest. The per-request `inference_geo` parameter covers model inference only.

Workspace geo is configured in the Claude Console. On the Workspaces page (`platform.claude.com/settings/workspaces`), the developer clicks **Create workspace**, enters a name, confirms the value in the **Workspace geo** field and clicks **Create workspace**. The value can't be changed later, and `"us"` is currently the only one available.